**Questions and Answers for Design System Maintainers Using the Design Plugin**

*How is the Design plugin from Anthropic's knowledge-work-plugins repository installed?*

Add the marketplace first, then install the plugin named `design`:

```bash
claude plugin marketplace add anthropics/knowledge-work-plugins
claude plugin install design@knowledge-work-plugins
```

*Which command deals with design systems?*

That is `/design-system`, one of the plugin's slash commands, the workflows that a user invokes explicitly. It has three uses: auditing a design system, documenting it and extending it. The material it works on is components, tokens and patterns.

*What does an audit check, and what does it produce?*

Running the following starts one:

```
/design-system audit
```

The component library is reviewed on three counts: consistency, completeness and naming conventions. The result is a report with specific recommendations for improvement.

*Does design system help depend on typing a command?*

Not entirely. The plugin also contains skills, which are domain knowledge that Claude uses automatically when relevant. The `design-system-management` skill manages design tokens, component libraries and pattern documentation.

*Which other skills address consistency?*

Two more list it in their descriptions. The `design-critique` skill evaluates designs for usability, visual hierarchy, consistency and adherence to design principles. For interface text, `ux-writing` aims at effective microcopy, defined as clear, concise, consistent and brand-aligned.